Cost reductions of up to 90% and latency reductions of up to 85% for long prompts are figures Anthropic gave on May 22, 2025 for customers who supply Claude with extensive background knowledge and examples. Anthropic tied these savings to long-running agents, such as those that coordinate with other systems, analyze complex documents or work through multi-step workflows. The numbers describe extended prompt caching on the Anthropic API, an opt-in 1-hour time to live for cached prompts that carries an additional cost.